**What a user supplies to connect an exchange to Tres Finance**

An account name, an API key and an API secret are the required values in the prompt template for connecting an exchange to Tres Finance, and comma-separated tags are optional. The template closes with a warning: "Keep API secrets private — do not share them in public channels." Claude asks in ordinary conversation, either field by field or in a single prompt, and is instructed not to use an HTML widget. This is step EX-3 of the tres-wallets-upload skill in the TRES Finance plugin for Claude Code.